**Reading saved Claude memory in the older Settings layout**

Reviewing what Claude has stored takes two steps for a legacy memory user whose app shows the older Settings layout. First the user goes to Settings > Capabilities, and then clicks "View and manage memory." Working notes from Claude Duet are absent from this view. The path is specific to the legacy Claude memory experience. If the older layout has Settings > Memory instead, the account is on the new memory experience and views its memory there.